**`inferenceGatewayOidc` (Claude Desktop on 3P)**

`inferenceGatewayOidc` is an object key, available since Claude Desktop 1.6889.0, that defines an external OpenID Connect identity provider for gateway sign-in in Claude Desktop on third-party (3P). It is used with `inferenceCredentialKind` set to `interactive`. The app sends the user's token from that issuer to the gateway as the Bearer credential. Your gateway must check the token's audience (`aud`), or it accepts any token from your tenant. The key is deprecated in favor of `inferenceIdpOidc` with `inferenceCredentialKind: "external-idp"`, but it keeps working.